Halfway through building a monthly shift roster for a restaurant chain, a scheduling agent keeps shuffling the same three cooks and never settles. Its developer currently stops the run, pastes the half-finished roster into a chat with a stronger model, and feeds the hint back by hand.

Claude Managed Agents (beta) has a feature for this: the advisor. An advisor is a second model that the session's primary thread, the main agent's own conversation, can consult mid-turn for strategic guidance. It suits planning an approach, getting unstuck, and reviewing work before finishing, so the hint arrives while the turn is still running.

The advisor is declared in the agent's `multiagent` block. This one pairs with an agent on `claude-sonnet-5-6`:

```json
{
  "type": "multiagent_20261001",
  "advisor": {"type": "enabled", "model": "claude-opus-5-6"}
}
```

Only the primary thread can consult it. Subagents cannot.